**Counting the approvals that could have been skipped**

Lars is a freelance web developer who approves dozens of permission prompts a day in Claude Code. He has started keeping tally marks on a notepad to judge whether letting the tool make more of those decisions would save him real effort.

The `/insights` command can give him an estimate. Claude Code 2.1.281 (September 23, 2026) added an auto mode recommendation to `/insights`. Auto mode is the mode in which a permission classifier reviews actions, and the recommendation estimates how many permission prompts auto mode could have handled in your recent sessions. Lars types `/insights` at the prompt and reads the auto mode recommendation. The figure comes from his own recent sessions, and it is an estimate, not an exact count of prompts that would disappear.